**Cutting a streamed thread turn short**

An agent that has seen enough of a reply may quit reading midway. On a Claude API message thread (beta) managed by the SDK helper, merely ignoring the rest is not sufficient: the stream must be ended or the thread isn't free for another turn. In some languages, exiting a construct handles it. Python exits the `with` block, C# exits `await foreach` (which disposes of the enumerator), and TypeScript exits the loop or uses `abort()`. Elsewhere an explicit call is needed, namely `Close` in Go and `close()` in PHP, Ruby and Java.